# Three mix-ups about Messages API features, corrected

Developers who extend an application on Claude's Messages API sometimes assign a job to the wrong feature. Each entry below gives a mistaken belief and the correction.

### "The browser use tool and the computer use tool are the same thing."

Their scopes differ. With the computer use tool, the thing being controlled through the Messages API is a desktop computer environment. With the browser use tool, Claude moves between webpages, reads their content and interacts with them. The developer runs that browser. A task inside a desktop spreadsheet program points to computer use, while a task that consists of filling in a web form points to browser use.

### "A system prompt that asks for JSON is as good as structured outputs."

Structured outputs return guaranteed JSON that is validated against a schema, meaning a definition of the fields and types that the output must have. A system prompt instruction doesn't guarantee even how a response starts, so its text has to be checked in code. When a parser depends on a schema, structured outputs are the feature to use. An `enum` in the schema also limits a value to fixed options, apart from capitalization on Claude 5.5 and earlier models.

### "`output_config.task_budget` is a hard limit on one reply."

Both halves are wrong. The parameter sets a task budget, which is a token budget spanning a full agentic loop, the whole multi-step run of an agent. It is also advisory.